**Planning memo: staffing Safety Case review on our Amazon Bedrock EFS platform**

To: operations leads

We serve Claude to our own customers through Amazon Bedrock and are offering them Enterprise Frontier Safeguards (EFS), which keeps retained prompts and responses in customer-controlled storage. EFS produces Safety Cases that someone has to review. Our workload depends on a choice made for each end customer, so please estimate it account by account.

**How customers are separated.** An end customer who uses EFS has a dedicated Bedrock project in our AWS account. We link that project to a user profile in our Anthropic organization, and Anthropic relies on the profile to tell end customers apart and to isolate a problem with one of them from the rest.

**What decides the reviewer.** For each eligible end customer we choose who holds the S3 bucket and KMS key. The holder stores the data and also reviews the Safety Cases. A customer who isn't eligible falls to Amazon on both counts.

| Customer's situation | Data location | Reviewer |
| --- | --- | --- |
| Eligible, bucket and key are ours | Our bucket | Our team |
| Eligible, bucket and key are theirs | Their bucket | Their team |
| Not eligible | Amazon's storage | Amazon |

**An estimate.** Take ten end customers. Five are eligible and have us hold the bucket and key, three are eligible and hold their own, and two are not eligible. We review Safety Cases for five customers, three customers review their own, and Amazon reviews for the remaining two.

**For contract conversations.** An eligible customer who asks to keep the data in their own bucket is also taking on the review of their Safety Cases.